A learner who wants a Claude Academy course covering topics such as next token prediction, knowledge, working memory and steerability, with a quiz and a badge at the end, is looking for "AI Capabilities and Limitations". Its lessons number 13 in total. The quiz and the completion badge are not counted among those 13; both appear under the "Course Quiz" heading that follows the final lesson.